**No detach events after a Claude Tag channel goes away**

Take a Slack channel with three Claude Tag Bundles attached. When the channel is removed, all three are detached, yet the Activity Feed shows no `ccr_agent_proxy_profile_unbound` event for any of them. The signal to use is the removal event, `ccr_agent_deleted`, read as ending every attachment on that channel. Programmatic access to Claude Tag is a beta API for Claude Enterprise organizations only.